Backdrop is a plugin listed in the Claude marketplace and made by BasaltLabs. It is described as an open gallery of animated backgrounds for Claude Desktop. The gallery holds moving backgrounds that a person can choose from, and the chosen one plays behind the chat in the Code tab. The marketplace listing for Backdrop carries an "Add to Claude" link.